An analyst at a small fund has a finished results report and a few minutes before a colleague expects it. She wants one last pass that touches every important area without redoing the full review. The earnings-analysis skill in Anthropic's anthropics/financial-services repository defines a "5-Minute Final Review" to run before an earnings update is sent to the user. It has eight items, in this order: Page 1, Numbers, Citations, Estimates, Charts, Length, Hyperlinks and Timeliness. Each comes with a short question, such as whether the rating is clear or whether the report is the right length. The rule for finishing is simple: if all items check out, the report is ready for delivery. It sits in the skill's best-practices reference, after the longer quality control checklist.